**Q: In Anthropic's terminology, a "transform" means we rewrite COBOL in Java and redesign how the system behaves along the way, right?**

Only the first half is right. Anthropic's September 2026 guide "How to prepare for AI-driven code modernization projects" defines a transform as a cross-stack rewrite that keeps behavior fixed, with COBOL to Java as its example. A team chooses it when the stack is the problem to resolve and the behavior is trusted. Changing behavior alongside the code is a different type, which the guide calls a reimagine. The target, or end state, of a transform includes everything an uplift (a same-stack version bump) needs, namely a runtime version and package set, plus the language, frameworks and architectural conventions that the new code must follow.